**I'm new to plugins and assumed I'd have to sign up for an account before studying anything with Quran.ai. Is that how it goes?**

No, an account isn't required for study. The listing for the Quran.ai plugin in the Claude marketplace ends with the plain statement "Study works without an account". The listing describes quran.ai as the official quran.com AI study companion from Quran Foundation (quran.org), to be used for any question about the Quran. According to that description, it grounds responses in verified Arabic Quran text, translations, authentic tafsir (commentary on the Quran) and language analysis such as grammar and word-by-word meaning.